A platform engineer, Amara, has a working AWS script that retires agent threads and passes the workspace in a header. A second business unit uses Google Cloud, and she is looking for the equivalent place to put its project and workspace.

In Anthropic's example for Archive Session Thread (Managed Agents beta) on Google Cloud (Anthropic managed), both go in the URL path on `claude.googleapis.com`. The prefix has this form, with the location set to `global`:

```
/v1/projects/{project}/locations/global/workspaces/{workspace_id}/invoke/...
```

After `invoke` comes the ordinary endpoint path, `/v1/sessions/$SESSION_ID/threads/$THREAD_ID/archive`. The example sends no `anthropic-workspace-id` header. Authentication is a bearer token produced by the `gcloud` command line:

```bash
-H "Authorization: Bearer $(gcloud auth application-default print-access-token)"
```

Amara therefore removes the SigV4 options from her copy of the script, builds the longer URL, and adds this header.